# Timeline: from install to staged checkout in ACME Tickets

This sequence follows a manual start of the entertainment demo in the anthropics/commerce-agents repository and then a visit to its storefront.

**1. Install.** Run `npm ci` in `examples/`. This comes before starting the pieces by hand.

**2. Start the API.** It listens on port 8003:

```bash
uvicorn entertainment.api.main:app --app-dir examples --reload --port 8003
```

**3. Dates shift at boot.** The fixture shows are written as of `dates_anchored_to`, a value in `catalog.json`. At boot, `shift_event_dates` in `api/mock_ticketing.py` advances them by whole weeks, which keeps them ahead of the clock. The same shift applies to the pacing book and to the order lines naming those shows.

**4. Start the web apps.** Running `npm run dev` in each directory serves the storefront on port 3003 and the merchant portal on port 3103:

```bash
(cd examples/entertainment/storefront-web && npm run dev)     # :3003
(cd examples/entertainment/merchant-web && npm run dev)       # :3103
```

**5. Find seats.** The storefront maps the room. The README's first sample turn asks for all-in tier options for The Headliner show on the Friday night and where each tier sits.

**6. Check the price.** The storefront itemizes the all-in price, which matches the second sample turn: "What's the face value and what are the fees?"

**7. Hold tickets.** The third sample turn asks for two lower bowl tickets to be held. Holds run on a server timer.

**8. Stage checkout.** The storefront stages checkout. The waitlist, the wallet and transfers are on the page as well.